**Tokens bound to a different issuer (MCP Inspector clearing)**

A token bound to a different issuer is one whose issuer is not the one that the revocation endpoint belongs to. When the MCP Inspector clears OAuth state holding such a token, it clears the token without revoking it and reports that no revocation took place. The token is not sent to an authorization server that never issued it.